**Can I cap our Claude API spending below what our tier allows?**

Yes. Each Claude API organization on the Start, Build, or Scale usage tier has a monthly spend cap, and you can set a lower limit of your own in the Claude Console:

1. Open Spend limits at `platform.claude.com/spending/spend-limits`.
2. Find your organization's **Monthly spend limit** and click **Adjust limit** or **Set limit** beside it.
3. Type in the new amount.

The amount you enter can't be higher than the cap of your current tier. On the Build tier, for example, the cap is $1,000 USD, so your own limit has to be $1,000 or less.